Nobody on the team at a podcast-editing startup can recall what data-retention arrangement the previous lead set up with Anthropic. They need to know, because they plan to send some customers' Claude requests through one workspace and everyone else's through another.

The arrangement in question is Legacy ZDR. ZDR stands for zero data retention, and a platform needs Legacy ZDR if it separates eligible end customers' traffic from other traffic by workspace. End customers are the platform's own customers.

To find out, open the Data retention page of the Claude Console at platform.claude.com/data-controls/retention and look at the setting of a new workspace. An organization without Legacy ZDR has standard data retention on its workspaces. If that is what the startup sees, it should ask its Anthropic account team about getting Legacy ZDR before separating any traffic.